For a per-agent view of token consumption in Claude Managed Agents (beta), no API call is required. Session usage rolls into your organization's totals in the Claude Console, where it is part of the figures at `platform.claude.com/spending/cost` (the **Cost** page) and at `platform.claude.com/spending/api-usage` (the **Usage** page). The second of these offers the split by agent: open it and set **Group by** to **Agent**.